**The Claude Code session picker and its basic keys**

The session picker is Claude Code's interactive list of saved conversations. It opens with `/resume` inside a session or with `claude --resume` and no arguments at the shell.

- `↑` / `↓` or `k` / `j` move between sessions.
- `Enter` resumes the highlighted session.
- `Space` previews its content, and `Ctrl+V` does too on terminals that don't capture it as paste.
- `Ctrl+R` renames the highlighted session.
- `Esc` exits the picker or search mode.